Imagine a session that grew while the new release of self-hosted Claude Managed Agents ran with higher limits. Roll back to smaller limits, and that session's next turn ends it permanently. The fix is to carry today's values into the old configuration. Raised `limits.max_event_read_bytes` and `limits.max_model_request_bytes` values get copied, except to 0.16.x or earlier, where either setting prevents startup. The memory limit goes on the server's service in the old `docker-compose.yml` for Docker Compose, or in `server.resources.limits.memory` for Kubernetes.